**How to handle a spend limit increase request with the Anthropic Python SDK**

A spend limit increase request is an object that an organization can read, approve or deny. In the Anthropic Python SDK, the methods for this are under `client.organization.spend_limits`, where `client` is an SDK client instance.

1. **Check the limits in effect.** Call `effective.list(**params)`. It sends GET /v1/organizations/spend_limits/effective and returns `SyncPageCursor[SpendSummary]`, a cursor page of spend summaries.
2. **List the requests.** `increase_requests.list(**params)` sends GET /v1/organizations/spend_limit_increase_requests and returns `SyncPageCursor[SpendLimitIncreaseRequest]`.
3. **Open one request.** Pass its ID to `increase_requests.retrieve(spend_limit_increase_request_id)`, which returns a single `SpendLimitIncreaseRequest` from GET /v1/organizations/spend_limit_increase_requests/{spend_limit_increase_request_id}.
4. **Decide.** Both `approve` and `deny` take the request ID and `**params`, and both send a POST, to the request's `/approve` and `/deny` paths respectively.

```python
def decide(client, spend_limit_increase_request_id, accept, **params):
    requests = client.organization.spend_limits.increase_requests
    if accept:
        # returns IncreaseRequestApproveResponse
        return requests.approve(spend_limit_increase_request_id, **params)
    # returns SpendLimitIncreaseRequest
    return requests.deny(spend_limit_increase_request_id, **params)
```

Two details are easy to get wrong. The decision methods return different types: approval gives back an `IncreaseRequestApproveResponse`, while denial gives back a `SpendLimitIncreaseRequest`, so a caller of `decide` must be ready for either one. The URLs are also uneven. Effective limits are nested under `spend_limits/` in both the SDK accessor and the HTTP path. Increase requests are nested only in the accessor, and their path uses the single segment `spend_limit_increase_requests`.